**What does `max_resumes=3` count?**

*Saw it in a teammate's Python code for Claude. Is it a per-client total?*

It is per turn. In the Anthropic Python SDK, `max_resumes` on `BetaAutoResumeMiddleware` limits how many resuming requests the SDK makes for each turn of Resumable Messages, the beta feature that continues a paused response in a later request.

```python
from anthropic import Anthropic, BetaAutoResumeMiddleware

client = Anthropic(middleware=[BetaAutoResumeMiddleware(max_resumes=3)])

with client.beta.messages.stream(
    model="claude-opus-5-6",
    max_tokens=32768,
    messages=[{"role": "user", "content": "Write a 20,000-word guide to SQL indexes."}],
) as stream:
    response = stream.get_final_message()

print(response.stop_details)
```

`get_final_message()` returns the combined response. Every request is billed, and a turn that reaches the limit can be left unfinished, so check the response.